**I assumed the Claude API's regex tool search took plain English like "find weather tools". Also, will capital letters in my tool names break matching?**

Plain English isn't the format for that variant. The tool search tool lets Claude look through your tool catalog and load definitions on demand, and with `tool_search_tool_regex_20251119` the search input that Claude writes is a Python `re.search()` pattern. A pattern can be at most 200 characters long.

Capital letters are no problem, because matching ignores case: the pattern `weather` also matches a description that says "Weather".

If you want Claude to search in natural language, declare the other variant, `tool_search_tool_bm25_20251119`. Either one works on Claude 4.5 and later models.